Several developers at a robotics company report to Wen that they finish the browser login and immediately get a "token expired / not yet valid" error from the Claude apps gateway. The token is seconds old. Wen then finds that the gateway host's clock is slightly off from the identity provider's.

The gateway validates the time claims in the id_token, the identity token issued at sign-in, and by default it allows no drift at all. The tolerance is the `clock_skew_seconds` field in the `oidc` block of `gateway.yaml`, whose default of `0` is strict. Raising it is the intended response when this error appears right after sign-in because of skew between the host and the provider. Wen picks a value that covers the drift he measured:

```yaml
oidc:
  clock_skew_seconds: 30
```